**Q: Primary thread or subagent for an overnight MCP Task? We run on Claude Platform on AWS.**

Primary thread. On Claude Platform on AWS, a Claude Managed Agents session (beta, with async tools) requires reauthentication 6 hours after the last user event. If that happens before the MCP Task ends, the session goes idle with an error and the script never receives the result. The way to avoid it is to send a `user.message` before the 6 hours are up. That message doesn't reauthenticate a subagent's thread, however, so delegating the long-running MCP call to a subagent leaves it unprotected. Keep the overnight task on the primary thread and send the `user.message` in time.